**Q: I'm writing our internal admin runbook for Claude and want a short "parent level" chapter. What belongs in it?**

Give it three entries. The parent organization, which normally comes with Claude Enterprise and holds your linked Claude Console and Claude Enterprise organizations, is home to these:

* **Single sign-on.** It is set up on the parent and serves all linked organizations.
* **Features that are turned on once.** The Compliance API is an example: enabling it for the parent applies it to every linked organization. Only some features work this way.
* **Groups.** A group connects Claude Enterprise members to custom roles, and it belongs to the parent organization.

A member's organization role, such as primary owner or user, is a Claude Enterprise organization role, so it fits better in the chapter on that organization.